Peak context fell from 333,977 tokens to 172,623, file reads dropped from 8 to 4, and memory operations rose from 2 to 3. Those were the results when the Claude Cookbook context engineering tutorial (March 20, 2026) gave an agent the same task, a synthesis of eight model organisms for aging research, first with an empty `/memories` directory and then with an earlier session's thorough notes on four of them. The saved notes came through the Claude API's memory tool, `memory_20250818`.